**Two `requires_action` idles for one open tool call. Is the server nagging me because I missed something?**

You haven't necessarily missed anything. A Claude Managed Agents session with async tools (beta) lets the agent keep working during tool calls, but when nothing else is running while your tool works, the session goes idle with `requires_action`. That can happen more than once for the same call.

For example, a deploy call with event ID `E1` opens, and `session.status_idle` lists it in `event_ids`. You send a message, the agent replies, and with the deploy still unfinished a second idle event lists `E1` again. If your client already started `E1` when its `agent.custom_tool_use` event arrived, it can ignore both idle events and send `user.custom_tool_result` when the tool completes.